An employment lawyer juggles several separate engagements and wants each offer review filed with the right one, using that engagement's own details.

The hiring-review skill in the employment-legal plugin of Anthropic's claude-for-legal repository handles this through matter workspaces. Claude is told to check `## Matter workspaces` in the practice-level CLAUDE.md. If `Enabled` is `✗`, the default for in-house users, practice-level context is used and the matter machinery stays invisible.

If workspaces are enabled but no matter is active, Claude is to ask which matter applies, inviting the user to say `practice-level` or run:

```
/employment-legal:matter-workspace switch <slug>
```

The skill then has Claude load the active matter's `matter.md` for context and overrides and write outputs to `~/.claude/plugins/config/claude-for-legal/employment-legal/matters/<matter-slug>/`. It must never read another matter's files unless `Cross-matter context` is `on`.